**Q: On my Mac, Cowork tasks that use a connected folder refuse to start, and I get an error that mentions a folder. We're on a third-party deployment. Any idea why?**

The folder named in the error is the one to fix. Claude Desktop v6.28899.6 (2026-11-20) changed Cowork on macOS and Linux so that connected folders, the folders you give Cowork access to, stayed closed while the app couldn't open a folder that it had to check. During that time, tasks with a connected folder didn't start wherever file tools run on your own computer, which is the case in third-party deployments like yours. Read the folder name from the error and resolve whatever keeps Claude Desktop from opening it.